**Q: If I set a small limit when listing Claude Enterprise plugins, will I miss some? We have a lot and I need all of them.**

You will not miss any where the SDK or the `ant` CLI fetches more pages for you. In that case `limit` on a Plugins API list sets the page size, not the total number of results. This Python loop keeps going past the first 20:

```python
client = anthropic.Anthropic()
plugins = client.organization.plugins.list(owner_type="organization", limit=20)

for plugin in plugins:
    print(f"{plugin.id}: {plugin.name}")
```

The reverse also applies: `limit` will not cap the output, so stop the loop yourself if you want only a few. The option is `Limit` in C# and Go, and `.limit()` in Java and Rust.